A drug safety physician wants to look through American reports of side effects and device problems, and to read full Canadian study reports for a comparator product. She sees that a regulatory research tool covers the US and Canadian regulators and assumes these records are included for everyone.

With Rhizome AI, a plugin in the Claude Marketplace, that assumption needs checking. Its listing places the FDA adverse event databases FAERS and MAUDE, along with Health Canada's clinical study reports (PRCI), among the 50+ additional databases that Enterprise accounts can search. The main datasets do include other FDA material, such as approvals, labels and recalls, and other Health Canada material, such as approvals and assessment reports. For adverse events and the PRCI clinical study reports specifically, she needs a Rhizome AI Enterprise account.